Claude Opus 5.6's data retention requirement, 30 days unless the organization is eligible for zero data retention, is not limited to the Claude API. It applies on cloud platforms as well, where a customer might need to turn data retention on. Amazon Bedrock adds one detail: retention that the account already turned on for another model can also apply to Claude Opus 5.6.